A member of a firm's review committee mostly cares about how the analyst arrived at a fair price for the stock, and she asks which exhibits will back that up.

The Valuation section in Task 4 (Chart Generation) of the initiating-coverage skill, from Anthropic's anthropics/financial-services repository, holds seven required charts:

- chart_28 DCF Sensitivity Heatmap, which is mandatory
- chart_29 DCF Valuation Waterfall
- chart_30 Trading Comps Scatter Plot
- chart_31 Peer Multiples Comparison
- chart_32 Valuation Football Field, which is also mandatory
- chart_33 Price Target Scenarios
- chart_34 Historical Valuation Multiples

DCF stands for discounted cash flow, and comps are comparable companies. The historical multiples data behind chart_34 is external and optional. The repository's README states that its agents do not make investment recommendations and that outputs are staged for human sign-off.